A materials chemist, Hana, has found a new coating process and must write it up for review in her company's Lightbringer organisation. She is unsure what structure the write-up should follow and wants to check it before sending.

The Lightbringer plugin for Claude handles this sequence. The write-up is an invention disclosure, a document describing a new invention. With Lightbringer connected, Hana can draft the disclosure against the Lightbringer authoring template, so it follows the expected form. She can then validate it against the schema, update it, and submit it for review. The plugin lists tools named for each step: `get_invention_template`, `create_invention`, `validate_invention`, `update_invention`, and `submit_invention`. The whole path from draft to submission stays inside her conversation with Claude.